# Basic review compared with tracked review in Claude Code Action

The solutions guide in anthropics/claude-code-action (`docs/solutions.md`) shows automatic pull request review in two versions. One has no progress tracking, and the other sets `track_progress: true` on `anthropics/claude-code-action@v1` to get tracking comments like those in v0.x.

**Triggers differ.** The basic workflow fires on `pull_request` with `types: [opened, synchronize]`, where `synchronize` stands for new commits. The tracking workflow lists four types: `opened`, `synchronize`, `ready_for_review` and `reopened`.

**Tools are identical.** Both examples pass the same commenting and reviewing tools through `claude_args`:

```yaml
claude_args: |
  --allowedTools "mcp__github_inline_comment__create_inline_comment,Bash(gh pr comment:*),Bash(gh pr diff:*),Bash(gh pr view:*)"
```

**Expected output differs.** For the basic version, the guide expects review comments on the PR itself, annotated inline where appropriate. For the tracked version it describes a sequence. A tracking comment appears saying "Claude Code is reviewing this pull request...", progress checkboxes are added to it as the work proceeds, detailed feedback is posted with inline annotations, and the tracking comment finally changes to "Completed".

**The guide lists benefits for tracking.** It says the tracked version displays an "In progress" status with checkboxes and automatically includes all PR details, comments and attachments. Teams coming from v0.x who miss tracking comments are named as a good fit. A custom prompt still works in this version: it becomes custom instructions while the GitHub context is maintained.